Before picking a home for a new exploit-testing lab tool, a university security team wants to know where its Cyber Verification Program approval can follow it. That program is one of those that give approved organizations more access.

Linked cloud accounts are how a program reaches a cloud account: the team proves in Anthropic's Verification Portal that it administers the account. Links can cover five platforms. Amazon Bedrock and Claude Platform on AWS come with an AWS account. Claude Models on Google Cloud (Anthropic managed) and Claude Models on Google Cloud (Google managed) come with a Google Cloud project. Claude in Microsoft Foundry comes with an Azure subscription.

Coverage by a link and availability of a program are separate questions. A link can't make a program work on a platform that doesn't offer it, so the team checks the Claude Help Center's list of platforms that offer the Cyber Verification Program.